For a soil-testing lab, a Go service has Claude process sample measurements with tools that run on the server. One response comes back with a container attached. The developer's loop carries only the message history and the tool list from one request to the next, so the container is dropped.

A manual tool-use loop on the Claude Messages API has one more thing to carry. Once a response has a container, its container ID must be sent on every later request. Store the ID when it first appears and include it in each following call to `client.Messages.New` in the Claude Go SDK.

The rule also covers resumed turns. A `pause_turn` stop reason (`anthropic.StopReasonPauseTurn` in Go) means a server-side tool hit its iteration limit, and the loop re-sends the request to continue. That re-sent request needs the container ID like any other.